Update first, then edit the device profile: that was the rollout order for the managed keys of Claude Desktop v5.11492.0, released 2026-11-12. The risk was a rejected profile, which also took the settings made in Setup out of effect. On Linux, one unknown key could make an older version refuse it; on Windows, older versions refused a profile made up entirely of unknown keys. One case reversed the order. To keep sites that need a client certificate loading across the update, administrators were to add `builtinBrowserClientCertificateHosts` beforehand on macOS and in a Windows policy that already set other keys.